An internal-tools maintainer gets a confusing report. His plugin's hook runs on a teammate's old laptop, yet on every freshly updated machine Claude Code says the hook `references ${user_config.*} in a shell-form command` and won't start it.

The difference is the Claude Code version. Before v2.1.207, a `${user_config.KEY}` plugin option referenced in a plugin hook, monitor, or MCP `headersHelper` command was substituted into the shell command. From v2.1.207 on, Claude Code refuses to start the component, because a value holding `$(...)`, backticks, or `;` would run as code in the shell.

He can compare builds with `claude --version`. To make the hook start on current versions, he keeps the option away from the shell: either he adds an `args` array so the hook runs in exec form, or he drops the reference and reads `$CLAUDE_PLUGIN_OPTION_<KEY>` inside the script.